**Q: I've built a few Claude skills, and my understanding is that adding a "Do NOT use for..." line is the only way to stop one from loading too often. Correct?**

That line, called a negative trigger, is one of three fixes in Anthropic's "The Complete Guide to Building Skills for Claude" for a skill that loads for unrelated queries. The second is to make the description more specific:

```
# Too broad
description: Processes documents

# More specific
description: Processes PDF legal documents for contract review
```

The third is to clarify scope. In the guide's example, a payment skill states that it is specifically for online payment workflows and not for general financial queries:

```
description: PayFlow payment processing for e-commerce. Use specifically for online payment workflows, not for general financial queries.
```